A string such as `repo:your-org/your-repo:pull_request` tells Anthropic that a GitHub Actions run came from a pull request in that repository. Had the run been an environment-gated deployment, the string would follow the pattern `repo:<owner>/<repo>:environment:<name>`, and a branch push would follow `repo:<owner>/<repo>:ref:refs/heads/<branch>`. Each pattern opens with the owner and repository and closes with the trigger context. This value travels in the `sub` claim of the identity token GitHub signs, which a workflow exchanges through Workload Identity Federation for access to the Claude API.